Priya runs long refactoring jobs in Claude Code overnight, and some mornings she finds that a turn died on an API error hours earlier with nobody told. Her existing `Stop` hook never ran, because `Stop` does not run after an API error.

She needs a `StopFailure` hook. Hooks are handlers, such as shell commands, that Claude Code runs automatically at set points in a session. `StopFailure` runs instead of `Stop` when a turn ends because of an API error, which makes it the place to log the failure, send an alert, or take a recovery action.

One limit shapes her script: `StopFailure` hooks have no decision control. Claude Code ignores the hook's output and its exit code, apart from the `terminalSequence` field. Her handler therefore has to do its work itself, for example by writing to a log or sending the alert.